**Q: How do you verify the API key is configured for computer-use-best-practices without echoing it to the terminal?**

The `first-run` skill for that demo, in Anthropic's claude-quickstarts repository, uses this one-liner:

```bash
[ -f .env ] && grep -q '^ANTHROPIC_API_KEY=.' .env && echo 'API key: set' || echo 'API key: missing'
```

It first tests that `.env` exists. It then runs `grep` in quiet mode (`-q`) to look for a line that starts with `ANTHROPIC_API_KEY=` followed by at least one character. The only output is `API key: set` or `API key: missing`, so the key itself is never printed. This fits the skill's rule that Claude checks for the key's presence and never displays the contents of `.env`.